**Firecracker**

Firecracker is a virtual machine technology designed for lightweight microVM isolation, and it is one of the options for isolating Claude Code and Agent SDK agents. It can boot a VM in under 125ms with less than 5 MiB of memory overhead. Firecracker also strips away unnecessary device emulation, which reduces the attack surface. The agent runs inside the microVM, which serves as its isolation boundary.